Your connectors can outlive the machine that you retire. Take a Claude Enterprise MCP tunnel served by a Kubernetes cluster and a Docker Compose host, each running its own install of the tunnel stack. Taking out the host leaves both the tunnel and its connectors as they are, and the procedure for this is removing one cluster or host. If the cluster is later retired too, it is the final install, so the right action then is removing the tunnel.